**Troubleshooting: a Message Batch was accepted, but its requests had invalid parameters**

*Symptom.* You submitted a batch to Claude's Message Batches API and the creation response looked healthy. The batch had `processing_status: "in_progress"`, and `request_counts` showed no errors. Validation errors turned up much later.

*Cause.* A batch is a list of requests, each made of a `custom_id` and a `params` object that carries ordinary Messages API parameters. The API validates each `params` object asynchronously, and it returns validation errors when processing of the whole batch has ended. A successful create call therefore does not confirm that your parameters are well formed.

The creation response for a two-request batch shows why it can mislead:

```json
{
  "processing_status": "in_progress",
  "request_counts": {
    "processing": 2,
    "succeeded": 0,
    "errored": 0,
    "canceled": 0,
    "expired": 0
  },
  "ended_at": null,
  "results_url": null
}
```

The `request_counts` field tallies requests under five headings: `processing`, `succeeded`, `errored`, `canceled` and `expired`. Right after creation, both requests count as `processing`. The zero beside `errored` reflects that starting state and is not a verdict on the input. Likewise, `results_url` and `ended_at` are `null` because the batch has not finished, and the same holds for `cancel_initiated_at` on a new batch.

*Fix.* Verify the request shape with the Messages API before you build the batch. Because `params` holds the standard Messages API parameters, the same values can be tried there first. Without that check you wait for the batch to end, and its `expires_at` is set 24 hours after `created_at`.